On his first morning, a newly hired accountant wants a small personal card that shows his own details from Workday, such as his name and job title. His Claude setup has the Sana from Workday plugin.

The plugin's `workday-onboard` skill builds this: the personal Workday onboard card. It uses one agent query for details of the signed-in worker, including name and job title, so the card is about the person who is signed in.

The skill has a narrow trigger. Its description says to "Invoke only when the user runs workday-onboard or asks for their Workday onboard card." The accountant therefore has two routes: he can run `workday-onboard`, or he can ask for his Workday onboard card. A general HR question meets neither condition, so the skill is not meant to be invoked for one.